**A one-sentence edit and a leap in the score**

One reworded sentence in a prompt rarely explains a dramatic leap in quality. If an LLM does the grading for a Claude-powered app and such a leap appears, the `/claude-api hillclimb` workflow starts from suspicion. The score cannot separate the two possible explanations, because a real improvement and a fooled grader both show up as a much higher number. The second case is a gamed judge, and only a check of the outputs reveals it.